`bucket_width` sets the time granularity of the Claude API's legacy Messages usage report, `GET /v1/organizations/usage_report/messages`. It accepts `"1d"` (the default), `"1h"` or `"1m"`. The companion parameter `limit` caps how many time buckets a response returns, and its default and maximum follow the chosen width. With `"1d"` the default is 7 days and the maximum is 31. With `"1h"` they are 24 and 168 hours, and with `"1m"` they are 60 and 1440 minutes.

```bash
curl -G https://api.anthropic.com/v1/organizations/usage_report/messages \
    -H 'anthropic-version: 2026-10-21' \
    -H "Authorization: Bearer $ANTHROPIC_API_KEY" \
    -d 'starting_at=2025-08-01T00:00:00Z' \
    -d 'bucket_width=1h' \
    -d 'limit=168'
```